An office coordinator at a small architecture firm can open the project folders in Dropbox, but not the partners' folder. He is about to link Dropbox to Claude and wonders what a search will cover: only the material he can open himself, or everything that the firm stores?

With the Dropbox connector for Claude, the answer is only what he can already open. The connector links a user's Dropbox files directly to Claude, and it respects that user's existing Dropbox permissions. Claude only works with files the user already has access to. In the coordinator's case, the project folders are within reach for searching, organizing and sharing, while the partners' folder stays outside it because his own Dropbox permissions don't include it. What Claude can work with through the connector follows the access he has in Dropbox.